Taking back the permissions that Anthropic holds in your cloud doesn't end the connection between your cloud account and your Anthropic organization. That action, which is open to you at any time, only revokes verification access, and the link in the Verification Portal survives it. One side effect applies to AWS accounts and Google Cloud projects: refreshing is unavailable until the access is back. Ending the connection is a different operation, called unlinking, and it goes through Anthropic support or your Anthropic account team.